**Q: `/report-pack` in Anthropic's Small Business plugin says "Saved. This runs the first Monday of each month." That means it will run by itself, correct?**

No, that confirmation does not make anything run. The plugin's chain-seams guide states flatly, "There is no scheduler in this plugin." Nine of the plugin's skills offer to make something recurring, and `/report-pack` confirms a schedule out loud in those words, yet no skill defines a scheduler and no runtime primitive for one is named. Saving a word like "weekly" into a report definition stores a string and does not wake anything up on a Monday. The guide lists this as a defect, and its rule is that an owner is told a schedule is set only if something was actually scheduled.